"Is the API key in the AWS console the same thing as the bearer token I keep reading about?" asks a junior developer adding Claude-written match recaps to an amateur chess league site. He likes the idea because it looks like the easiest option.

They are one thing: Amazon Bedrock API key is AWS's name for the bearer token accepted by Claude in Amazon Bedrock. It lets software call the `bedrock-mantle` endpoint without signing requests with AWS credentials.

Easy does not make it the default choice. AWS recommends signing with temporary AWS credentials whenever possible, which places bearer tokens last among the three authentication paths, behind the recommended Bedrock service role and IAM assumed roles. If the league site's backend is able to sign its requests, it should take one of those two paths. The token is reserved for software that can't sign.